**Set Connector Request Block and `503` responses**

Set Connector Request Block, an endpoint of the Claude API's beta Connectors API for Claude Enterprise organizations, blocks a directory connector in steps, and each step takes effect on its own. A `503` response therefore means that the call may have stopped part of the way. Members whom it had already denied stay denied, and no block was recorded. Repeating the call finishes the work. The path is `POST /v1/organizations/connector_request_blocks/{directory_connector_id}`.